**Are Claude Approvals rules just file-path matching?**

No. In Anthropic's Claude Ship, a policy for the Claude Approvals agent (beta) can go beyond file paths by using classifiers that the team defines. The policy, written as a file in the repo, offers several further controls. It can set the number of people each change needs, it can require a person on sensitive code, and it lets the team choose whether the author counts. Classifiers do have a cost: they are billed on the tokens they use.